A trademark clearance check or a freedom-to-operate triage cannot be run without knowing which jurisdictions count, and a portfolio register follows renewals jurisdiction by jurisdiction. For those reasons, the /clearance, /fto and /portfolio skills of the ip-legal plugin in anthropics/claude-for-legal are fed by what the user says during setup about where they hold registrations and enforce. The cold-start interview gathers that information in its part called "Jurisdiction footprint."